App Attest mode, written `.appAttest`, is how an app built with Claude for Foundation Models (a beta Swift package for iOS, macOS, visionOS and watchOS 27, all in beta) reaches Claude with nothing secret inside it. The app embeds no API key, and you run neither a back end nor a proxy. Anthropic hands each verified device a short-lived access token and bills the usage to your workspace. The mode works only on a physical device, and only when requests go to the Claude API at `api.anthropic.com`.

```swift
ClaudeLanguageModel(
  name: .sonnet5,
  auth: .appAttest(clientID: "clid_...")
)
```